**Q: When I click an Action button in the email-agent demo for the Claude Agent SDK, do I still have to fill in the details? And is there any record afterward?**

You don't fill anything in. An Action is a specific operation that you trigger from the chat interface, and clicking it directly executes code with all parameters already pre-filled. The chat agent supplied those parameters during the conversation, when it created the Action from a template.

The code that runs has full capabilities: it can perform email operations, use AI and call external APIs. As for the record, every execution is tracked in a log, which serves as an audit trail and helps with debugging. Those logs are JSONL files under `agent/custom_scripts/.logs/actions/`.